The reorganizing job finished without trouble, yet Henrik's sales-coaching agent still has the same messy memory as before. Henrik, a contractor maintaining the agent, checks the memory store it uses and finds nothing different. He suspects the job silently did nothing.

This is the default behavior of a dream in the Claude API's Dreams API (research preview). A dream is an asynchronous job that reads a memory store and past sessions and writes a reorganized version. Unless told otherwise, it writes that result to a new memory store and doesn't change the input memory store. The tidied version therefore exists separately from the one Henrik inspected.

If he wants the result written into the store the dream read from, the setting is `output_behavior` set to `update_existing`. With it, the dream writes into the input memory store instead of a new one.